**What is `JsonField<T>` for?**

*Browsing the Anthropic Java SDK's code, I noticed fields are held as `JsonField<T>` where I expected a plain `T`. It looks like needless wrapping. What does it buy?*

The wrapper type makes three things possible in the Anthropic Java SDK:

1. **Undocumented functionality.** It allows you to use parts of the Claude API that aren't documented.
2. **Lazy validation.** The API response can be checked against the expected shape lazily.
3. **Absent versus null.** A field that is missing altogether can be represented differently from a field that is present and explicitly set to null.

These three features are the reasons the SDK represents its fields with `JsonField<T>` in place of the bare type.